**I assumed admins have no control over the timeout for MCP tool calls in Claude Desktop. Is that still true?**

That has not been true since v1.37937.0. That Claude Desktop release, dated 2026-08-25, added the managed configuration key `mcpToolTimeoutSec`, an `integer` that sets the MCP tool call timeout.

The name depends on how you deliver configuration. For MDM deployment through a plist or the registry, use `mcpToolTimeoutSec`. For JSON delivered in a local file or through bootstrap remote configuration, the field is called `toolTimeoutSec` and belongs in the `mcp` object:

```json
{
  "mcp": {
    "toolTimeoutSec": "<integer>"
  }
}
```

Replace the placeholder with a whole number. The key first shipped in v1.37937.0, so confirm that your devices run that release or a newer one.